Ingrid runs infrastructure for a publishing house. Looking at a batch of recently issued keys, she needs to tell which ones act on behalf of an employee and which act on behalf of an automated pipeline, and guessing from key names has proved unreliable.

The answer is in the `platform_api_key_created` activities that the Claude Compliance API returns from `GET /v1/compliance/activities`. For an identity-linked API key, meaning a key that acts as a specific user or service account, two fields apply. `principal_id` is the tagged ID of that identity: "user_01HX..." for a user or "svac_01HX..." for a service account. `principal_type` is the kind of identity, with the possible values `"user"`, `"service_account"` and `"unspecified"`.

Both fields are absent when a key is not linked to an identity, so Ingrid's report treats them as optional.